**Q: Added cache markers to my Claude chatbot. Which numbers should I look at on, say, turn five?**

Look at the `usage` object of the Messages API response. With the Python SDK:

```python
print(response.usage.model_dump_json())
```

Assuming that you mark the final block of the final message with `cache_control` on every turn, a correct prompt caching setup shows this pattern:

- `cache_read_input_tokens`: the tokens in the conversation up to the previous turn, served from the cache.
- `cache_creation_input_tokens`: the tokens in the new assistant and user turns, which are being written now.
- `input_tokens`: minimal.

The pattern holds for each request while the turns arrive within the default 5-minute cache lifetime. Cache writes on turn five are expected, because every turn adds content that wasn't cached before.